**Watch, look back or write: choosing an events method in Ruby**

Code that works with a Claude Managed Agents (beta) session needs its events in three ways. To see activity as it happens, open the live SSE stream with `stream_events`. To review what already occurred, call `list` and walk through its pages using `auto_paging_each`. To put something into the session, such as a user message or a tool confirmation, use `send_`. All three live under `client.beta.sessions.events` in the Ruby SDK and identify their target by session ID.

```ruby
stream = client.beta.sessions.events.stream_events(session.id)
client.beta.sessions.events.list(session.id).auto_paging_each { |past| puts past.id }
client.beta.sessions.events.send_(
  session.id,
  events: [{type: "user.message", content: [{type: "text", text: "Review the auth module"}]}]
)
```